**Worked example: security review in a Claude Code plugin**

A team wants `my-plugin` to review individual changes and also to audit all route handlers. Like skills, hooks and MCP servers, the two components they need each have a default folder, an optional key in `.claude-plugin/plugin.json` that replaces or adds to that folder, and a user-facing name. The team sticks with the default folders.

For single reviews they define a subagent, an assistant with separate instructions and a context window of its own, to which Claude can hand a task and from which it receives a result. One Markdown file under `agents/` defines it:

```markdown
---
name: security-reviewer
description: Reviews code changes for security issues. Use after edits to authentication or input handling.
model: sonnet
---

You are a security reviewer. Read the changed files and report injection, authentication, and secrets-handling risks.
```

The frontmatter names the subagent and states when it applies; the text below it is the system prompt. Its full name becomes `my-plugin:security-reviewer`, and a user calls it with `@agent-my-plugin:security-reviewer`.

For the audit they add a workflow, a JavaScript file in `workflows/` made of a `meta` block and a body that orchestrates several subagents:

```javascript
export const meta = {
  name: 'audit-routes',
  description: 'Audit every route handler for missing auth checks',
}

const found = await agent('List every .ts file under src/routes/.', {
  schema: { type: 'object', required: ['files'], properties: { files: { type: 'array', items: { type: 'string' } } } },
})

const audits = await pipeline(found.files, file =>
  agent(`Audit ${file} for missing authentication checks.`, { label: file }),
)

return audits.filter(Boolean)
```

The first `agent()` call lists the files, and `pipeline()` audits each one. Users start it with `/my-plugin:audit-routes`.